**Our write access list in a Claude Tag Bundle has 1,200 entries from claude.ai, and I need one more repo on it. What's the move?**

Shrink and add in a single request. A list you add to may contain at most 1,000 distinct entries, so send Update Bundle Repositories a list of 1,000 or fewer that includes the new repository. Anything larger returns `400` with `repository_limit_exceeded`. An `owner/*` entry counts as one, which can help, though the write access list can't hold both `owner/*` and a repository of that owner.

Without an addition, the oversized list stays workable: you can read it, send it back, and remove entries. The Claude Tag API is in beta, for Claude Enterprise organizations only.